# Resource blocks in Claude Agent SDK tool results

A custom tool in the Claude Agent SDK is a function that Claude can call during a conversation, and its handler answers with a `content` array of blocks. One block type, `resource`, embeds a piece of content and labels it with a URI. It suits tools whose output is a generated file or a record pulled from an external system.

The block has `type: "resource"` and a nested `resource` object with these fields:

| Field | Purpose |
| :- | :- |
| `uri` | Identifies the content; any URI scheme is accepted |
| `text` | Holds the content when it is text |
| `blob` | Holds base64-encoded content when it is binary |
| `mimeType` | Optional media type |

A block supplies `text` or `blob`, never both. Binary content is limited to TypeScript. In Python, the SDK removes binary resources from the tool result and logs a warning.

The URI is an identifier only. Even a `file://` URI is never opened by the SDK, so the content has to travel inside the block. In this TypeScript handler return value, the report is the string in `text`, and `file:///tmp/report.md` is a label that Claude can reference:

```typescript
return {
  content: [
    {
      type: "resource",
      resource: {
        uri: "file:///tmp/report.md",
        mimeType: "text/markdown",
        text: "# Report\n..."
      }
    }
  ]
};
```

The shape of this block, like the shape of an image block, is taken from the `CallToolResult` type of the Model Context Protocol (MCP). The MCP specification holds the full definition of that type.